Noor installed Claude Code on Alpine Linux with apk and has been getting builds that trail the newest release by roughly a week. She likes trying each release the day it appears and wants her machine to follow that faster pace.

Her installation points at the apk repository's `stable` channel. An apk installation picks its channel by repository, not through the `autoUpdatesChannel` setting, so switching means editing `/etc/apk/repositories`. She removes the stable line and adds the `latest` repository:

```sh
sed -i '\|downloads.claude.ai/claude-code/apk/stable|d' /etc/apk/repositories
echo "https://downloads.claude.ai/claude-code/apk/latest" >> /etc/apk/repositories
```

The `latest` channel serves every release as soon as it ships, whereas `stable` skips releases with major regressions. Claude Code does not auto-update apk installations, so Noor picks up new versions by running `apk update && apk upgrade claude-code`.